**Why a teammate's prompt cache lasts five minutes**

In a Claude Code agent team, an experimental feature, a teammate running in the in-process display mode gets a prompt cache that lasts five minutes by default. A Claude subscription doesn't change this. The reason is that these requests aren't in the cache TTL bucket that governs how long the main conversation's cache lives. You can extend the lifetime to an hour, with the trade-off that the API charges a higher rate for 1-hour cache writes. To do so, give `subagentPromptCacheTtl` the value `1h`.